A language-tutoring app's operator has enabled the outbound proxy on her agent server, but the dispatcher she stopped earlier is still down and the agents' machines aren't configured for the proxy.

What remains is the sandboxes' side of `cma-egress`, the egress gateway in self-hosted Claude Managed Agents on Kubernetes. She runs `kubectl -n cma-server get svc` to list the server's two Services, named `cma-server` and `cma-server-egress` in a new install. In `cma-values.yaml` she changes `egress.mode` to `gateway` and adds a `gateway` block with those names, keeping the other `egress` values:

```yaml
egress:
  mode: gateway
  gateway:
    serviceIP: 34.118.224.53   # the address that you chose
    serverService: cma-server
    serverEgressService: cma-server-egress
    apiServerCIDRs:
      - 203.0.113.10/32        # the cluster's API endpoint
```

`serviceIP` is the Service-range address chosen for the gateway. This upgrade also starts the dispatcher again:

```bash
helm upgrade cma kubernetes/chart --namespace cma -f cma-values.yaml --wait
```